Rafael writes long, chatty docstrings out of habit, full of team history and notes to colleagues. Now he is turning his Python functions into tools for Claude and wonders where to write each tool's description and input schema.

With FastMCP, the Python framework for MCP servers, he doesn't write them separately. FastMCP derives a tool's JSON schema from the function's type hints and uses the docstring as the tool description:

```python
@mcp.tool(annotations={"readOnlyHint": True})
def search_items(query: str, limit: int = 10) -> list[dict]:
    """Search items by keyword. Returns up to `limit` matches ranked by relevance."""
    return upstream_api.search(query, limit)
```

Here `query: str` and `limit: int = 10` feed the schema, and the one-line docstring describes the tool. The `build-mcp-server` skill in Anthropic's mcp-server-dev plugin advises keeping docstrings terse and action-oriented, because they land in Claude's context window verbatim. Rafael's team notes would be sent along too, so he trims them out.